The operations manager at a regional trucking company relies on a decades-old dispatch system and a handful of carrier portals, and none of them plug into Claude the way some of his newer tools do. Many everyday tools connect directly to Claude, but internal dashboards, legacy systems, and vendor portals often don't. Claude in Chrome closes that gap by letting Claude work in those apps through the browser. Because the extension sees the page and can click, type, and navigate in it, Claude does not need a direct connection to the dispatch system or the portals; it uses them the way the manager would, through the same web pages he opens in Chrome.